If summarizing a Claude API conversation recovers less space than expected, the number of turns preserved word for word is one thing to check. Preserved turns return to Claude at their original length, so a longer verbatim tail means a smaller saving. Keeping six turns of a given conversation frees less room than keeping two. This is how keep-tail compaction, the beta pattern that summarizes older turns only, behaves.